**Timeline: from login to multi-agent review with the road trip planner quickstart**

This is the order of events for a first run of the road trip planner, the Claude Managed Agents sample in `managed-agents/roadtrip-planner` of anthropics/claude-quickstarts. Its walkthrough is meant to be worked top to bottom.

**Before provisioning.** The organization must already have Managed Agents access. The user signs in with `ant auth login`, and that one login serves both the CLI and the app. An API key from platform.claude.com also works, once `ANTHROPIC_API_KEY` is uncommented in `.env`. The two vendor keys are added to `.env` at this stage too.

**Provisioning.** With `ant` 2.0 or later and `jq` installed, the user runs:

```bash
npm install
./agents/setup.sh
```

The script invokes `ant apply` with `--yes`.

**Launch.** `npm run dev` starts the app, and the user opens http://localhost:3000. On page load each browser gets a single session, remembered in the `roadtrip_planner_session_id` cookie, so the sandbox has warmed up before anyone types a question.

**The README's four steps, in sequence.**

- Step 2 is the vault demo. It only lands once a real conversation exists, so it follows step 1.
- Step 3 is the model picker, built on `agent_with_overrides`.
- Step 4 is the multi-agent review. Asking for a single fact is not enough here; the request has to be for a full itinerary.